**Computer use (beta) capability**

"Computer use (beta)" is a capability in Claude Enterprise custom roles. Computer use lets Claude see the screen and use the apps that the user allows. The capability grants access to it in Chat and Cowork unified, in Claude Code (the Code tab in Claude Desktop, and the terminal on a Mac), and in Claude Duet for Mac. It is in beta and is rolling out to organizations gradually.